Screenshot pixels are the unit to use when reporting the cursor's location to Claude during computer use. If the application scales screenshots down before returning them, the reported position is in the space of those returned images. The reply is brief text, and `X=512, Y=384` is an example of the format. An application sends it in response to a `tool_use` block with `"toolset_name": "computer"`, an `input` of `{}` and the name `cursor_position`, one of the member tools of `computer_toolset_20260801`.